**I copied `client.beta.agents` from a Python example into my Java project. Shouldn't that be the path in the Anthropic Java SDK as well? I have a Rust port coming next.**

That spelling belongs to the Python SDK. In the Anthropic Java and Rust SDKs, the beta Managed Agents API for agents is reached through method calls:

```
client.beta().agents()
```

Both `beta` and `agents` take parentheses, and the same form applies to your Rust port. The related Java classes and Rust types are named `BetaManagedAgents*`, meaning their names begin with `BetaManagedAgents`. For classes, builders and signatures in Java, see `anthropics/anthropic-sdk-java` on GitHub; for Rust method signatures, see `anthropics/anthropic-sdk-rust`.